**A Claude Code watch and other people's code**

A watch, Claude's ongoing pull request work after `/ship`'s review or `/steward`, can run other people's code on your computer with your credentials. That code arrives by two routes:

- **The base branch**: Claude can merge it into yours, including scripts that run by themselves.
- **Other people's pushes to your branch**: Claude is instructed to merge them in.

Claude leaves such a merge to you if Claude Code sees that it would change Claude Code's settings, `.mcp.json` or git's config files.